# Decision guide: dictation or voice mode in Claude?

Claude offers two ways to use your voice, and they do different jobs. Dictation converts your speech to text, so you enter a prompt by speaking instead of typing. Voice mode is a full two-way conversation: you speak to Claude, and Claude speaks back. Voice mode is a beta feature on the Free, Pro, Max, Team, and Enterprise plans, available on Claude Mobile (iOS and Android), Claude Desktop, and the web. It is built to work best from a phone.

**Are you working in Claude Cowork or Claude Code?** Use dictation. Both products offer it, and neither offers voice mode.

**Does the task depend on projects or skills you set up in Cowork?** Voice mode cannot reference them, because voice mode is not available in Cowork. Stay in Cowork and dictate your prompt there.

**Do you want to hear the answer?** Choose voice mode. It is particularly useful for:

- a briefing on what's coming up while you get ready for the day
- exploring a new topic while commuting, exercising, or doing chores
- developing ideas out loud when typing would slow you down
- practicing for an interview or an important conversation
- talking through a thought the moment it comes to you

**Will part of the conversation need the keyboard?** That doesn't rule out voice mode. A single conversation can move between text and voice, and the earlier context carries over each time. You can begin by typing and continue hands-free, or type something specific such as a URL or code partway through a spoken conversation.